**Q: MCP reply to a request: what forms can it take?**

Two. In the Model Context Protocol (MCP) 2026-07-28 schema, a reply is a `JSONRPCResponse`, a response to a request that contains either the result or an error. It is defined as a union:

```ts
type JSONRPCResponse =
  | JSONRPCResultResponse
  | JSONRPCErrorResponse;
```

`JSONRPCResultResponse` is the successful form and carries a `result` field of type `Result`. `JSONRPCErrorResponse` indicates that an error occurred and carries an `error` field of type `Error`. Both forms include `jsonrpc: "2.0"`. Code that handles a `JSONRPCResponse` therefore needs to cover both cases: one for the result and one for the error.